**"`plugin eval` is currently in early access"**

Claude Code prints this message and exits 1, before doing anything, when you run `claude plugin eval` or `claude plugin eval init` on a build older than v2.1.269. That version is the first in which the command is generally available. To fix it, check your version and update:

```bash
claude --version
claude update
```

Then run the command again in a fresh session.